In the Claude Admin API, the member endpoints (`/v1/organizations/users`) and invite endpoints (`/v1/organizations/invites`) are the same for Claude Console (Claude Platform) and Claude Enterprise (claude.ai) organizations. The group endpoints (`/v1/organizations/rbac_groups`) and custom-role endpoints (`/v1/organizations/rbac_roles`) are different: they exist only for Claude Enterprise, and a Claude Console organization cannot use them.